**I'm generating a "who can use this plugin" table from share records. Is each record a confirmed grant of access?**

Treat each one as conditional. The Plugins API for Claude Enterprise lists three kinds of share on a member-owned plugin:

- `organization`: every member
- `rbac_group`: one group
- `organization_member`: a single named member, identified by `user_id`

You can narrow the list to one kind with the `target_type` filter on `GET /v1/organizations/plugins/{plugin_id}/shares`. A listed share grants access only while that kind of sharing is switched on for your organization in claude.ai. If group sharing is off, for example, an `rbac_group` share can still be listed without giving its members access. Check the claude.ai sharing settings before labeling a row as active.